**Running `FlexibleOrchestrator` on the water-bottle task**

`FlexibleOrchestrator` is constructed with two prompt templates, one for the planning orchestrator and one for the workers, and is started with `process()`. The Claude Cookbook's Python orchestrator-workers example passes a product-description task and a context dictionary with a target audience and key features. No `model` argument is given, so the default `claude-sonnet-5-5` applies.

```python
orchestrator = FlexibleOrchestrator(
    orchestrator_prompt=ORCHESTRATOR_PROMPT,
    worker_prompt=WORKER_PROMPT,
)
results = orchestrator.process(
    task="Write a product description for a new eco-friendly water bottle",
    context={
        "target_audience": "environmentally conscious millennials",
        "key_features": ["plastic-free", "insulated", "lifetime warranty"],
    },
)
```